**Q: Someone told me I can note my plugin's folder layout right inside a Claude Code command file, using an HTML comment. Is that actually recommended?**

Yes, it is one of the best practices in the command-development reference of the plugin-dev plugin (anthropics/claude-plugins-official). The recommendation is to document the plugin's file structure in an HTML comment (`<!-- ... -->`) within the command's Markdown file, with the tree rooted at `${CLAUDE_PLUGIN_ROOT}/`, the variable that resolves to the plugin directory's absolute path:

```markdown
<!--
Plugin structure:
${CLAUDE_PLUGIN_ROOT}/
├── scripts/analyze.js  (analysis script)
├── templates/          (report templates)
└── config/             (configuration files)
-->
```

The example covers the scripts, templates and config directories, and it gives each entry a short note in parentheses describing what it holds.